# Comparison: how one change travels under each Collaborate mode pattern

Collaborate mode gives Zoom App participants real-time shared state. The Zoom plugin in Anthropic's knowledge-work-plugins repository shows three patterns for it, and they differ in how an update is sent and received.

| Pattern | Sending | Receiving |
|---|---|---|
| Server relay (Socket.io) | `socket.emit('state-update', { key, value })` | `socket.on('state-update', ...)` |
| SDK message passing | `zoomSdk.postMessage()` with a JSON string payload | `onMessage` listener |
| CRDT (Y.js) | `sharedMap.set()` | `sharedMap.observe()` |

With the server relay, which the plugin's guide recommends for apps with a backend, the server is the source of truth. Before exchanging updates the frontend joins a room named after the meeting:

```javascript
socket.emit('join-room', { roomId: meetingUUID.meetingUUID });
```

Message passing has the app wrap and unwrap state itself. The sender serializes an object with a `type` field, and the receiver parses `event.payload` and checks that type before applying the data:

```javascript
await zoomSdk.postMessage({
  payload: JSON.stringify({ type: 'state-sync', data: state })
});

zoomSdk.addEventListener('onMessage', (event) => {
  const message = JSON.parse(event.payload);
  if (message.type === 'state-sync') {
    applyState(message.data);
  }
});
```

The guide's shared counter applies this approach with just the `connect`, `postMessage`, `onConnect` and `onMessage` capabilities. An increment raises the local count, re-renders and posts a `count-update` message, and each receiver replaces its count with the number it received.

In the Y.js pattern the state sits in a shared map, obtained with `ydoc.getMap('app-state')`. Writing a key syncs it to all peers automatically, and an observer reads `event.keysChanged` to learn which keys were altered.